**Q: I run IT purchasing at a mid-sized company, and our approvals take ages. I assumed DoorDash just put AI tools through its regular vendor review like everything else. Is that right?**

No. Andy Fang, DoorDash's co-founder and CTO, said the company set up a special procurement and review process for AI tools. He described it in an Office Hours interview with Boris Cherny, the creator of Claude Code at Anthropic, while recounting how DoorDash introduced Claude Code in 2025. DoorDash worked closely with its IT security teams on the process. Speed was Fang's reason: the industry and the landscape were moving so fast that DoorDash wanted people to get access to the tools "pretty much right away."